**Pairing session: why the `openssl` commands for an MCP tunnel look the way they do**

Two engineers were preparing certificates for a manual (no programmatic access) Docker Compose install of MCP tunnels on Claude Platform, which is in research preview.

The newer engineer asked why certificates were needed when the proxy's port `:8080` speaks plain WebSocket. Her colleague answered that TLS runs one layer further in: the inner handshake takes place inside the WebSocket stream and presents the server certificate, and Anthropic checks it against the certificate authority (CA) registered in the Claude Console.

They created the CA first:

```bash
openssl req -x509 -newkey rsa:2048 -nodes \
  -keyout data/ca.key -out data/ca.crt \
  -days 3650 -subj "/CN=mcp-tunnel-ca" \
  -addext "basicConstraints=critical,CA:TRUE" \
  -addext "keyUsage=critical,keyCertSign,cRLSign" \
  -addext "subjectKeyIdentifier=hash"
```

She wondered whether the three `-addext` lines could go. He kept them, since spelling out the extensions makes the CA satisfy the certificate requirements whatever defaults a distribution ships in `openssl.cnf`.

Next came the server certificate:

```bash
cat > data/tls.ext <<EOF
subjectAltName = DNS:${TUNNEL_DOMAIN},DNS:*.${TUNNEL_DOMAIN}
authorityKeyIdentifier = keyid,issuer
extendedKeyUsage = serverAuth
EOF

openssl req -newkey rsa:2048 -nodes \
  -keyout data/tls.key -out /tmp/server.csr \
  -subj "/CN=${TUNNEL_DOMAIN}"
openssl x509 -req -in /tmp/server.csr \
  -CA data/ca.crt -CAkey data/ca.key -CAcreateserial \
  -out data/tls.crt -days 90 \
  -extfile data/tls.ext
```

She suggested `-copy_extensions` in place of the extra file. He pointed out that their host ran OpenSSL 1.1.1, and that flag needs 3.0 or later, while `-extfile` works on 1.1.x. He also pointed at the wildcard entry: the Subject Alternative Name (SAN), the list of hostnames a certificate covers, must contain `*.<tunnel-domain>`.